**Looking up an endpoint ID from its URL in Python**

Updating or deleting an organization webhook endpoint (Claude API, beta) requires its ID, and you may remember only its URL. Printing both side by side solves that. Put an Admin API key in the `ANTHROPIC_API_KEY` environment variable and run this Python SDK code:

```python
client = anthropic.Anthropic()

endpoints = client.beta.organization.webhooks.list()

for endpoint in endpoints:
    print(f"{endpoint.id}: {endpoint.url} ({endpoint.state})")
```

The method doing the work is `client.beta.organization.webhooks.list()`, and the output also reveals each endpoint's `state`.